For the past year, Joel has used a personal Claude account registered to his work email address. Now his employer has set up a Team plan, an admin has posted a URL for everyone to join, and he hesitates, unsure whether clicking it forces him to give up the account he already has.

The URL is an invite link, which lets teammates join a Claude Team or Enterprise organization without an individual email invitation. Someone who joins this way and already has a personal account on the same email address has a choice: keep both accounts, or close the personal one. One condition applies. Keeping both is not an option if the organization has claimed the person's account. Anthropic's Help Center covers the subject further in "Move your personal Claude account to a Team or Enterprise organization."